# Data retention as a condition of model access

For seven Claude models, the way an organization handles data determines whether it can use the model at all. Anthropic calls them Covered Models: Claude Opus 5.6; Claude Mythos 5, 5.1 and 5.2; and Claude Fable 5, 5.1 and 5.2. Each requires 30-day data retention unless the organization qualifies to use it with zero data retention (ZDR).

## The rule follows the model

Changing platforms does not remove the requirement, which holds wherever these models are offered. What changes is who keeps the data. On the Claude API, a term that here includes Claude Platform on AWS, Anthropic handles the retained data. On Amazon Bedrock and Google Cloud's Agent Platform, it remains inside the cloud provider's environment, and each platform's own documentation gives the enablement steps.

## Two kinds of zero data retention

The first is EFS ZDR, which is in beta. An organization that qualifies for Enterprise Frontier Safeguards (EFS) and sets it up can use Covered Models under it. One limit is firm: protected health information (PHI) must not be sent to a workspace that uses EFS.

The second is Legacy ZDR, where the answer varies by model family. The six Claude Fable and Claude Mythos models are unavailable unless Anthropic has expressly authorized their use. Claude Opus 5.6 depends on whether the organization is eligible, which it must check.

An organization that already has Legacy ZDR has one further option. It can apply for a data retention exemption, which lets it use supported Covered Models under Legacy ZDR for internal use. That application covers three platforms: the Claude API, Claude Platform on AWS, and Claude Models on Google Cloud (Anthropic managed).